**My team uses Claude in Slack. I filtered usage with someone's claude.ai user ID in `claude_tag_user_ids[]` and got nothing back. What did I get wrong?**

That filter expects Slack user IDs, such as `U0123ABCDEF`, not claude.ai user IDs. On the Claude API's beta `GET /v1/organizations/analytics/usage` endpoint, `claude_tag_user_ids[]` selects Claude Tag (Claude in Slack) usage attributed to specific Slack users. It never matches usage that isn't Claude Tag, or Claude Tag usage not attributed to a single user.

A second filter, `claude_tag_categories[]`, selects by spend category: `dm`, `engaged`, `monitoring`, `proactive` or `scheduled`. Usage with no category never matches it.

```
claude_tag_user_ids[]=U0123ABCDEF&claude_tag_categories[]=dm
```

For breakouts, use `group_by[]=claude_tag_user_id` or `group_by[]=claude_tag_category`.